**Getting a different voice or format from Claude Code**

A person who wants a consistent voice, length, or format in every Claude Code response has two sources for it. One is the set of ready-made options that comes with Claude Code, which includes Concise for briefer replies. The other is writing the instructions personally. Either route produces an output style: the first is a built-in style and the second is a custom one.